**A correct Claude Tag URL that looks like a missing endpoint**

A `404` on every cURL call, as though the endpoint weren't there, is what the Claude Tag API (beta, Claude Enterprise only) returns when the beta opt-in is absent. The other headers don't make up for it. A request can carry the key in `x-api-key`, set `anthropic-version` to `2026-10-21`, declare `content-type: application/json` for its JSON body, and still fail. The header that every request also needs is this one:

```text
anthropic-beta: experimental-claude-tag-2026-10-21
```